`WaitTool20261101` is the Claude Messages API tool that the model calls when it has nothing to do until a running tool call has a result. Despite the name, the API does not wait once the model makes a `wait` call. The developer decides when the conversation resumes by sending the next request, and does so when a result is ready, when any `timeout_seconds` in the `wait` call's input has passed, or when the developer's own `max_wait_seconds` has passed.